Criteria written as a Markdown list are not passed to a Claude Managed Agents (beta) session as a bare string. With the TypeScript SDK, the string is wrapped in an object whose `type` is `"text"` and whose `content` holds the Markdown, and that object becomes the `rubric` of a `user.define_outcome` event. A `description` says what to produce. The session's ID goes first in the send call, and the event goes inside `events`:

```typescript
const STARTER_RUBRIC = `# Report rubric - starter, tune the criteria
- No placeholder text, TODOs, or empty sections remain
`;

await client.beta.sessions.events.send(session.id, {
  events: [{
    type: "user.define_outcome",
    description: "Write a competitor-pricing report as report.md",
    rubric: { type: "text", content: STARTER_RUBRIC },
    max_iterations: 5,
  }],
});
```